A data analyst at a grocery chain built a handy add-on under his own account, and the platform engineer wants the whole merchandising Slack channel to have it. The API answers `400` with `plugin_not_available`.

In the Claude Tag API (beta, for Claude Enterprise organizations only), a channel gets plugins through a Bundle attached to it. A member's own plugin can't be added to one. The plugin has to be owned by the organization or published by Anthropic.

Three more conditions are worth checking for the same error. Content scanning must not be withholding the plugin. For a plugin from a marketplace that Anthropic publishes, the organization must not have hidden that marketplace. Some plugins from Anthropic's marketplaces also need the marketplace added, or the plugin approved, in claude.ai before Update Bundle Plugins accepts them.